meeting-ai-overview is a skill in the Meeting.ai plugin, which is listed in the Claude marketplace. It is meant for the moment a user asks what Meeting.ai can do. The skill also applies when the user asks about their meetings, notes, transcripts, action items, contacts, Drive files, exports, tags, sharing, or workspaces in Meeting.ai.